When Claude asks which of your connectors a new plugin should use, the choice doesn't lock you in, and the same holds for your other answers, since all of them can be revised afterward. Questions like this come once you have explained the job the plugin is meant to help with. They are the second step of describing and saving a plugin through **Create with Claude**, available from the plugins **Add** menu in claude.ai and the Claude desktop app.